Position decides how the Claude Messages API treats assistant text that an application wrote itself. Placed earlier in the list, as in this Python SDK argument, it is allowed as an ordinary past turn. Placed at the very end of `messages`, it becomes the start of Claude's response, which is called a prefill. Only Claude 4.5 and earlier models that aren't retired on the platform accept one, while other models answer with a 400 error.

```python
messages=[
    {"role": "user", "content": "Name a primary color."},
    {"role": "assistant", "content": "Red."},
    {"role": "user", "content": "Name another one."},
]
```